# Worked example: a week of edits in the Enterprise Admin Console

An administrator manages Claude Desktop 3P through the Enterprise Admin Console, where Anthropic hosts the configuration. All devices run Claude Desktop 20.12914.0 or later.

**Monday.** She edits the model list, turns off Slides, and adds a workspace folder that Claude can write in. On these versions all three changes apply without a relaunch, and turning off Design would too.

**Tuesday.** She adds a second writable folder and changes the model list again, while another change that needs a relaunch is pending. This time the folder and the model list wait for that relaunch.

**Wednesday.** She makes an old workspace folder read-only. That change begins to apply before any relaunch and can interrupt running sessions, and removing the folder would behave the same way. Some changes to the allowed and blocked plugin MCP servers also begin to apply early.

**Thursday.** The 24 hours that users normally get to relaunch seems too short for her team. On the **Telemetry & updates** page she sets **Configuration relaunch window** to 72, which is inside the permitted range of 0 to 336 hours. Had she entered 0, apps would require the restart the moment they saw a change.

**Friday.** She reorders two permission policies, which are the settings that apply to particular groups of users. The Owners receive an email alert that identifies her. Adding or removing a policy triggers the same alert, as does any change to where apps connect or sign in, or to what can run on users' devices.